**In my computer use driver's `close()`, I tear down my VNC connection and then call the parent's close. That's the normal order, right?**

For the beta computer toolset in the Claude SDKs, reverse it. A subclass of `BetaAbstractComputerToolset20260801` that overrides `close()` calls the parent's `close()` before anything else, so that no tool call is still using the desktop when the connection goes away. Your display connection is closed second. In the TypeScript SDK:

```typescript
override async close(): Promise<void> {
  await super.close();
  await this.display.close();
}
```

The Python SDK version follows the same order:

```python
def close(self) -> None:
    super().close()
    self.display.close()
```

In both snippets, `display` is your own wrapper around the desktop, such as the VNC client you mentioned.